**Tagging Claude Office add-in spans for routing or attribution**

Some OpenTelemetry collectors need particular resource attributes before they can route or attribute a span. The Claude Office add-in sets three on its own: `service.name`, `service.version` and `git.sha`. An admin can layer more over those, written as `key1=value1,key2=value2` pairs the way `OTEL_RESOURCE_ATTRIBUTES` expects them, for instance:

```
team.name=platform,deployment.environment=prod
```

They are then attached to the OpenTelemetry Resource of each span. The manifest key that takes them is `otlp_resource_attributes`.